**Q: My worker crashed reading `retry-after` on a Claude API 429, because the header wasn't there. Is that a glitch? I figured I'd default to a short sleep and loop.**

It's probably not a glitch, and looping may get you nowhere. A 429 caused by the usage tier's monthly spend cap is sent without `retry-after`. Most 429s are retryable, but this one is the exception: retries fail until access resumes.

On the Messages API you can confirm the cause from the error body, where `error.details.error_code` equals `enforced_spend_limit_reached`. When your worker sees that value, have it stop retrying and surface the error to someone instead of sleeping and trying again.